A developer on a helpdesk ticket-sorting tool ran `ant auth login` this morning to sign in to `ant`, the command-line tool for the Claude API. The agents that his commands list are not the ones he expected, and logging in again changes nothing.

One cause to check is his shell environment, because an environment variable can override the credentials from `ant auth login`. The CLI reports this condition itself:

```bash
ant auth status
```

The command warns when an environment variable is overriding the login. It also confirms the organization and workspace that he is logged in to, so he can check for a wrong login in the same step. If the warning appears, an environment variable is taking precedence over his login, and his shell settings are the place to look.